**Q: "Already submitted by another organization" when I hit Submit for review on our plugin. It's our repo. Now what?**

That message in the developer portal for Anthropic's directory (claude.ai/directory/manage) means a different organization has already submitted the same GitHub repository and folder, so the portal refuses **Submit for review** for yours. If your organization owns the repository, email `directory@anthropic.com`. One case has a separate route: if the earlier submission is one that you made yourself through the earlier Claude Console form, follow the process for moving an earlier submission to the developer portal instead.